**Five jobs for Zoom diagnostics**

Checking readiness before a user joins a meeting, predicting video session quality, capturing diagnostics for support and triage, certifying managed devices, and validating incident response are five situations where a Zoom integration can use diagnostic tests. All five are served by the Zoom Probe SDK, and they appear as its high-level scenarios in the `probe-sdk` skill. That skill ships inside the Zoom plugin for Claude, found under `partner-built/zoom-plugin` in Anthropic's knowledge-work-plugins repository on GitHub.